The `<response>` section carries the agent's final answer in the Claude Cookbook "Tool evaluation" notebook (September 10, 2025, Python, `claude-sonnet-4-6`). The evaluator system prompt wants it concise, directly addressing the question, and formatted by answer type:

```text
- If you cannot solve the task return <response>NOT_FOUND</response>
- For numeric responses, provide just the number
- For IDs, provide just the ID
- For names or text, provide the exact text requested
```